**What `CLAUDE_CODE_ADDITIONAL_DIRECTORIES_CLAUDE_MD` loads**

With `CLAUDE_CODE_ADDITIONAL_DIRECTORIES_CLAUDE_MD` set, Claude Code loads these files from a directory added with `--add-dir`:

* `CLAUDE.md`
* `.claude/CLAUDE.md`
* `CLAUDE.local.md`
* `.claude/rules/*.md`

Two exceptions narrow the list. Rules that set a `paths` field, which scopes a rule to matching files, are not loaded from the additional directory. Its `CLAUDE.local.md` is skipped if you exclude `local` from `--setting-sources`.